While writing an onboarding guide for new hires, engineering manager Lena needs to list the reviewers that come with the code review plugin her team has adopted. The plugin is PR Review Toolkit from the Claude plugin marketplace, and it contains six agents. Comment Analyzer checks documentation against the code. PR Test Analyzer looks for gaps in test coverage. Silent Failure Hunter looks for hidden error handling problems. Type Design Analyzer evaluates type invariants and encapsulation. Code Reviewer checks compliance with project guidelines. Code Simplifier suggests ways to make code clearer. In her guide Lena can write the six names exactly as the plugin uses them: Comment Analyzer, PR Test Analyzer, Silent Failure Hunter, Type Design Analyzer, Code Reviewer and Code Simplifier.